**Plugin descriptions max out at 500 characters, so I can size my column to 500?**

*Storing `description` from plugin version responses in the Claude Plugins API for our Enterprise org.*

Allow more room. The 500-character limit governs `description` in an uploaded manifest, and a description that the manifest takes from a `SKILL.md` is cut to its first 500 characters. The value returned on a plugin version can run longer. If the manifest's description equals the first 500 characters of exactly one distinct skill `description` in the version's `components` (the list of what it contains), the API returns that skill's `description` in its place. Make the column nullable too, since `description` is null when the manifest declares none.